**Running Claude Code on a dev box or cloud VM**

Your code sits on a dev box or a cloud VM rather than on your laptop, or you have a task that should be able to carry on once the laptop lid is shut. If you can reach that machine with `ssh`, Claude can run there. After adding an SSH connection, open the **Code** tab in Claude Desktop, begin a session, and choose the remote machine. This way of working in Claude Code is known as an SSH session.